**Test organization for identity provider-issued assertions**

Identity provider-issued assertions in Enterprise Managed Auth (Claude Team and Enterprise plans) are signed by the customer's identity provider rather than by Claude. Testing them takes a Claude organization that signs in through Okta, and Claude-issued assertions can be tested there too. To build one:

1. Get an Okta org from the Integrator Free Plan.
2. Verify a domain and set up SSO for the Team organization.
3. Give every test user an address on that domain.
4. Sign in to Claude through SSO before testing.